Ahead of a budget meeting, a newspaper group's finance chief asks what the newsroom's claude.ai projects would have cost without discounts. The developer has been storing only one cost figure per project and was about to estimate the other.

Each row of a Usage and Cost Analytics API cost report already includes it. `list_amount` is the cost at list prices, and it sits beside `amount`, the cost after discounts and before any credits. A row might show `"list_amount": "96000.000000"` and `"amount": "86400.000000"`, both decimal strings in cents, meaning $960.00 and $864.00 USD.

One exclusion affects how to read the answer. On a seat-based Enterprise plan, neither amount includes usage that seats cover, so `list_amount` isn't a list-price figure for that usage. Reports by project and project tag are in beta (header `analytics-usage-cost-2026-08-24`) and limited to Claude Enterprise organizations.